`items` is the read-only list returned by the `anthropic_rbac_roles` data source in the Anthropic Terraform provider. Each entry describes one RBAC (role-based access control) Role through five read-only attributes: `id`, `display_name`, `source`, `created_at` and `updated_at`. Four of them are strings, while `source` is a nested set of attributes that says whether the role is built-in or custom.

```hcl
data "anthropic_rbac_roles" "all" {}

output "role_ids" {
  value = [for r in data.anthropic_rbac_roles.all.items : r.id]
}
```